A market researcher keeps forty tabs open and hands Claude one long instruction: visit a list of competitor sites, gather prices, compare them, and draft a summary. The browser drags and the work crawls along.

Two remedies apply to performance issues with Claude in Chrome, the browser extension offered on paid plans (Pro, Max, Ultra, Team, and Enterprise). One is to close unnecessary tabs, which frees up browser resources. The other is to consider breaking complex tasks into smaller steps.

For the researcher, that means shutting the tabs unrelated to the job and splitting the request. He might ask Claude to gather the prices first, then request the comparison, and leave the summary for a final, separate step.